**I redo our competitive teardown every quarter in Claude Cowork and I'm tired of re-entering the same rivals and instructions. Any way to keep them?**

Create a project from your working folder, meaning the folder on your machine that holds your product overview, positioning one-pager and competitor material, and that Claude reads from and writes to. With a project made from that folder, three things stay attached: your competitor list, your instructions and memory.

This step is recommended specifically for teardowns that get refreshed each quarter. The basic setup is only to drag the files into one folder and point Claude at it, and the project is the addition for recurring work like yours.